**Scoring what a coding agent did, not what it said**

A transcript is an agent's account of its work, so an LLM judge reading one evaluates the narration. For a Claude agent that changes an environment, the evidence lies in the environment itself. Give the task a throwaway workspace and inspect the result with code: whether the tests pass, the diff applies without conflict, the expected files, rows or values exist, off-limits areas are untouched, and steps and tool calls stayed inside budget. This approach is grading the end state.